**Q: Brex Explorer is a tool for analysts who already write SQL, isn't it?**

It was built for the opposite audience. Sumeet Marwaha's Data & Analytics team at Brex created Brex Explorer to make data accessible to everyone at the company, including employees who are not SQL experts. It is a text-to-SQL interface, meaning it turns a plain-text question into a database query, and it is powered by Anthropic's Claude Code and MCP servers. A sales manager can ask: "How many customers exist with over $10 million in their Brex account in Jacksonville, Florida and were onboarded in the last year?" Brex Explorer translates the query, runs it and summarizes the results, as Anthropic described in October 2025.